**Q: Base44 is a database hosting service, right? I saw its Claude connector mention schemas.**

Not according to its own description. Base44's listing in the claude.com marketplace calls it "an AI-powered app builder that turns ideas into production-ready apps, faster." Schemas come up because the apps Base44 generates have data models, and the Base44 connector for Claude can query an app's data and update its entity schemas. The product being described is still a tool for building whole apps, with data as one part of them. The words "production-ready" and "faster" are the listing's own characterization of Base44, and the listing offers no measurements alongside them.